**Choosing what a Claude Code plugin eval tests**

If you name nothing, a plugin eval uses the directory you are in. You can instead point it at another plugin directory, narrow it to a single `case.yaml` or `prompt.md` file, or identify an installed plugin by `name` or `name@marketplace`. The form `name@skills-dir` works as well. For a folder loaded through `--plugin-dir`, write `name@inline`, supported from Claude Code v2.1.349. Each of these goes in the optional `target` position of `claude plugin eval [target] [options]`, a command introduced as requiring v2.1.269 or later.